# How to answer Claude Code dialogs with `y` and `n`

From v2.1.280, Claude Code's default keys for permission and confirmation dialogs are Enter for `confirm:yes` and Escape for `confirm:no`. Up (`confirm:previous`) and Down (`confirm:next`) move through the options, and Space (`confirm:toggle`) toggles a selection. All of these belong to the `Confirmation` context. To add letter keys for confirming and declining, follow these steps.

1. Run `/keybindings` to create or open `~/.claude/keybindings.json`.
2. Check whether the bindings are already there. Before v2.1.280, `y` was bound to `confirm:yes` and `n` to `confirm:no` by default, and a file that `/keybindings` created before that version lists both lines. They remain in effect until you delete them.
3. If they are missing, add this block:

```json
{
  "bindings": [
    {
      "context": "Confirmation",
      "bindings": {
        "y": "confirm:yes",
        "n": "confirm:no"
      }
    }
  ]
}
```

4. Save the file. Claude Code picks up the change without a restart.

Consider the reach of these bindings before keeping them. Dialogs rely on `confirm:yes` and `confirm:no` for accepting and cancelling even when they ask no yes-or-no question. A bare letter bound in this context therefore works on dialogs that never display it as a key, and pressing `y` can accept one of them. Typing is unaffected: while a text field has focus, `y` and `n` are entered as ordinary letters.

You may not need the block at all. A dialog that displays `y` and `n` as its keys reads those letters on its own, with no binding required.